**I think the Anthropic Computer Use Demo lets me point Vertex at my own credential file instead of the default login. Is that true?**

That is true. The demo's Vertex example authenticates with Google Cloud Application Default Credentials: it runs `gcloud auth application-default login` and mounts `application_default_credentials.json` into the container. As an alternative, you can set the `GOOGLE_APPLICATION_CREDENTIALS` variable to use an arbitrary credential file. For details on that variable, the demo's README refers readers to the Google Cloud Authentication documentation at https://cloud.google.com/docs/authentication/application-default-credentials#GAC. With either approach, the credentials must have appropriate permissions to use Claude on Vertex.